Fraud review and anti-money laundering (AML) checks have most of their workflow structure in common. Anthropic uses the pair to show why a Claude skill made for one team can be reworked for a different one, provided the two share structure or workflows. A second team is usually quicker to add than the first one was. This compounding of skills is described under the Scale phase of the Claude adoption roadmap in "Claude for the financial industry."